While debugging a research assistant, Tomás sees a burst of tool calls in his Claude Messages API logs and cannot tell where they started. Did the model ask for each one itself, or did something running on the server make the calls for it? The `caller` field of a tool use block answers this. Its type, `ToolUseCaller`, records which party invoked the tool call: the model directly, or a server tool on its behalf.

`ToolUseCaller` is one of three types:

- `DirectCaller`, a tool invocation directly from the model.
- `ServerToolCaller`, a tool invocation generated by a server-side tool.
- `ServerToolCaller20260120`.

On the generic `ToolUseBlock`, `caller` defaults to this value:

```json
{"type":"direct"}
```

Tomás adds `caller` to each log line and groups the calls by it, making sure his code handles all three types.